Owen, a support engineer, keeps asking developers which request failed and why. Their C# service catches every Claude failure the same way and searches the message text for keywords to guess the cause.

Version 13.5.0 (2026-11-04) of the Anthropic C# SDK made that guessing unnecessary. It added exception classes for HTTP statuses and API error codes. `AnthropicServiceException` gained `Body`, `Type`, `ApiMessage`, `ErrorCode` and `Details`, and `AnthropicApiException` gained `RequestID` and `WorkspaceID`. On 13.5.0 or later the team can log the properties directly:

```csharp
static void LogCause(AnthropicServiceException e) =>
    Console.WriteLine($"{e.Type} {e.ErrorCode} {e.ApiMessage}");

static void LogIds(AnthropicApiException e) =>
    Console.WriteLine($"{e.RequestID} {e.WorkspaceID}");
```

The same release added error details types, new error type values and an `ids` filter for listing workspaces.